**Questions and answers: standards, frames and page counts in differentiated science lessons**

The answers below describe the `k12-lesson-differentiation` skill from Anthropic's GitHub repository anthropics/k12-teacher-skills, as it applies to science. The skill adapts a teacher's existing lesson for students below, at and above proficiency level and records the content in `differentiation.json`.

*What value does the subject field take?*
For a science lesson, `shared.subject` is the string `"Science"`.

*May the standard be paraphrased in the file?*
No. The Performance Expectation (PE), which is the standard that the lesson targets, is entered verbatim in `shared.standard_code` and `shared.standard_text`.

*Where do the sentence frames for student writing go?*
They go in `shared.sentence_frames`. For science these are CER frames, meaning supports for a response built from a claim, evidence and reasoning. The skill asks for plain text, with blanks large enough for handwriting, and it places the frames with the writing space of the task that they support.

*Does the teacher get a separate plan for each tier?*
No. The teacher document is a single integrated differentiated lesson plan, arranged by the phases of the lesson. It accompanies three student worksheets, one for each tier.

*How long can the documents be?*
The lesson plan may run to 5 pages at most. Worksheets are capped at 2 pages apiece, whether they serve Group A (below), Group B (at) or Group C (above).